Convincing login portals, phishing distribution, and spoofed identities can all come from ordinary-looking AI tools: code generation platforms, agentic go-to-market tooling, and image generation, respectively. Because the stated purpose appears benign, strong safeguards and controls may not reveal the malicious intent. Anthropic makes this point in its July 22, 2026 article "How Outtake built a cyber investigator on Claude." In the same piece, Alex Dhillon, CEO of the cybersecurity platform Outtake, says AI makes the average attack quicker to execute and lets it capture deeper access.